# Case study: a bicycle shop assistant outgrows its single breakpoint

A retailer ran a tool-using support assistant on the Claude Messages API with prompt caching. Its prompt held tool definitions, fixed instructions, a catalog retrieved as RAG (retrieval-augmented generation) context and rebuilt daily, and the conversation. A single `cache_control` breakpoint sat on the final message.

**First finding: the dashboard undercounted.** It plotted `input_tokens` alone, which covers only uncached tokens following the last breakpoint. The team replaced it with `cache_read_input_tokens + cache_creation_input_tokens + input_tokens`, the real total and the breakdown needed to understand costs and rate limit usage.

**Second finding: busy turns lost the earlier entry.** Some turns added so many tool calls and results that the breakpoint landed 20 or more blocks past the previous cache write. At that distance the prior entry lies outside the lookback window, a case that calls for additional breakpoints.

**Third finding: sections changed on different schedules.** Instructions were rarely edited while the catalog changed every day. Giving each its own breakpoint let the two be cached independently, so a catalog update left the tools and instructions segments valid. This layout fits RAG applications with large document contexts, multi-tool agent systems, long-running conversations and applications that tune prompt parts separately, and it gives explicit control over what is cached.

**Fourth finding: extra breakpoints did not cover setting changes.** Caching works alongside vision, tool use and thinking, yet a customer's first photo changed whether the prompt contained images and broke the cache. Modified tool use settings break it too. Switching thinking modes or changing the extended-mode budget invalidates cached message prefixes, and possibly system prompts and tools, because that configuration is rendered into the prompt. Altering `output_config.effort` can do likewise.